**Q: The API token for one of my Claude Code scheduled tasks got pasted into a shared chat. Can it fire all my tasks, and how do I kill it?**

Each Claude Code cloud scheduled task (research preview) has its own token, scoped to triggering that task only. Open that task's **Edit scheduled task** dialog on the web. Two controls sit next to the token in the API trigger's panel, and both take effect immediately:

- **Regenerate** rotates the token. The previous token stops working, and the **Token generated** dialog shows the new one once.
- **Delete token**, the trash icon next to **Regenerate**, turns off API access and removes the API trigger.